**The supervisor and Claude Code auto-updates**

The supervisor is the Claude Code background service that runs background sessions, the ones listed in agent view (research preview). Following a Claude Code auto-update, it restarts itself onto the new version. It also moves idle sessions over to that version, and it does this work in the background. The automatic move is for sessions that are idle.